**Briefing: campaign status and CRM handoff in XO Medtech for Claude**

**What the plugin is.** The Claude marketplace lists a plugin called XO Medtech. With it, users handle their XO Medtech campaigns from their AI assistant: they plan outreach, draft in their own voice, run the daily to-do list, send approved contacts to their CRM (customer relationship management system) and check campaign health. This briefing covers the last two activities. Each has its own skill, meaning a named task in the plugin.

**Campaign status.** The campaign-health-check skill answers requests such as asking for a campaign status. It can report on one XO Medtech campaign or on every campaign. The summary has four parts: outreach progress, what is overdue, who replied and what to do next.

**CRM handoff.** The push-approved-to-crm skill carries out two actions for a contact. It approves the contact's outreach email in XO Medtech, and it sends the contact, the contact's company and the email to the CRM that the organization has connected. The user's confirmation is part of each step.

**How the two differ.** The campaign-health-check skill works at the level of campaigns, and its product is a summary for the user to read. The push-approved-to-crm skill works at the level of a contact, and it takes actions: an approval inside XO Medtech and a transfer to the connected CRM. A user who wants to know who has replied across all campaigns needs the first skill. Moving a contact and an approved email into the CRM calls for the second.